A newsletter service summarizes news articles with Claude and resends any declined request to a second model. The developer's cost estimate assumes that every one of these resends earns a credit.

That assumption fails for some refusals. With Resumable Messages (beta, header `resumption-2026-10-08`), the credit for retrying on another model, called fallback credit, depends on the resumption token. The resumption token replaces the fallback credit token and gives the same credit. A refusal provides it when `stop_details.resumption.type` is `available_on_other_model`.

When the type is `unavailable`, there is no token, and starting the turn again on another model gets no fallback credit. The service should check the type before resending, pass the token in `resumption.token` within 5 minutes when one exists, and budget tokenless restarts as uncredited.